Forty clients use a restaurant-scheduling assistant, and the forty-first turns out not to qualify for the safeguards program that covers the others. The account team wants to start the client on Monday using the usual workspace.

Claude Platform handles this case with a second workspace. Before serving a customer who isn't eligible for Enterprise Frontier Safeguards (EFS), the company creates a separate workspace that has EFS off and Human Review on. Human Review is an Anthropic team's review of what safety monitoring finds, and turning on EFS switches it off, so the existing workspace can't fill this role.

Storage may need attention in the new workspace too. Models that require 30-day data retention need the **Anthropic managed** card there, which is the Claude Console's option for storage that Anthropic runs. The step is optional overall: it matters only to a company that serves customers without EFS.